**Q: I keep seeing operation IDs like `listGCP` and `addGCP` in the Zoom Phone API. What are those for?**

They belong to the Group Call Pickup tag and manage group call pickup objects. The Phone reference in the partner-built Zoom plugin for Claude (anthropics/knowledge-work-plugins) lists five operations for the objects themselves:

```
GET    /phone/group_call_pickup             listGCP
POST   /phone/group_call_pickup             addGCP
GET    /phone/group_call_pickup/{groupId}   GetGCP
PATCH  /phone/group_call_pickup/{groupId}   updateGCP
DELETE /phone/group_call_pickup/{groupId}   deleteGCP
```

`listGCP` lists the objects and `addGCP` adds one. The three `{groupId}` operations get a call pickup group by ID, update its information and delete it. `GetGCP` starts with a capital letter, unlike the other four.